# Estimating worksheet: how much context will a Skill use per request?

An Agent Skill's context cost depends on which of its files Claude opens. Use this worksheet for a Skill on the Claude API, with a supported model such as `claude-haiku-5-5`.

**A. Fixed cost.** Each Skill's name and description are always loaded, at roughly 100 tokens per Skill.

**B. Count the Bash calls.** A Skill file reaches the context as a tool result. Claude issues a command like the one below, and the contents return in the result's `stdout`:

```bash
cat /mnt/skills/pdf/SKILL.md
```

The `SKILL.md` body takes under 5k tokens. Any file it references, `forms.md` for example, needs a Bash call of its own and costs nothing until it is read.

**C. Sort your traffic by request type.** The user's request determines the reads:

| Request | Files read | Files skipped |
| --- | --- | --- |
| "Extract the text from this PDF and summarize it" (custom `pdf-processing` Skill, not the pre-built `pdf`) | `pdf-processing/SKILL.md` | `FORMS.md` |
| "Fill out this PDF based on what you know about me" | `/mnt/skills/pdf/SKILL.md`, then `/mnt/skills/pdf/forms.md` | Files the task doesn't need |

The summary request adds one tool result from the Skill, and the form request adds two.

**D. Account for bundled material.** A Skill meant for the Claude API can't download reference data or install packages while it runs, since its sandboxed container permits neither. Reference material therefore ships inside the Skill directory. Count a reference file only for the requests that read it. For scripts, which Claude runs through bash, count only their output.